**Making aliases and shell functions available to Claude Code**

An alias, function, or shell option that you rely on can be used by the commands Claude runs through Claude Code's Bash tool, even though those commands have no shell process in common. What Claude gets is whatever Claude Code captures when it sources your shell's startup file. Note that the sourcing happens in a non-interactive shell. The file read is `~/.zshrc` or `~/.bashrc`, depending on your shell, so that is the place to define them.